A mining company's roster sync pushes geologists into a Claude Enterprise team every night and records some attempts as HTTP 400. The developer cannot tell whether those geologists have their access or not.

When the Admin API adds a member to a group, it returns 400 if the person is already in the group. It also returns 400 if the group is a `scim` group, whose membership the identity provider manages. In the first case there is nothing left to do, and in the second the change belongs in the identity provider.

Reading the group first, in Python with `read:rbac_groups`, separates the cases:

```python
client = anthropic.Anthropic()
group_id = "rbac_group_01UvWxYzAbCdEfGhIjKlMn"

group = client.beta.organization.rbac_groups.retrieve(group_id)
if group.source_type == "scim":
    print("Change membership in the identity provider")
```

For other groups, the sync can list the members and skip user IDs already present.